Henrik, a support engineer with low vision, keeps his speech software at a slow rate. When Claude Code starts, the opening line is cut off midway because the interface appears and the voice jumps to it.

In screen reader mode, its flat-text output, Claude Code holds the first interface render after the startup confirmation line so the reader can speak that line in full. `CLAUDE_AX_STARTUP_QUIET_MS` sets the length of that hold in milliseconds, with a default of `3000`. Henrik extends it in Windows CMD:

```batch
set CLAUDE_AX_STARTUP_QUIET_MS=8000
claude
```

His first keystroke ends the hold early, so he never has to sit through all eight seconds. A value of `0` renders immediately, and the cap is `600000` (10 minutes). The variable requires Claude Code v2.1.217 or later and is ignored in project and local settings.